Remove Workspace From Service Account can be called from a shell with curl against the Claude API:

```bash
curl https://api.anthropic.com/v1/organizations/service_accounts/$SERVICE_ACCOUNT_ID/workspaces/$WORKSPACE_ID \
    -X DELETE \
    -H 'anthropic-version: 2026-10-21' \
    -H "Authorization: Bearer $ANTHROPIC_API_KEY"
```

Set `SERVICE_ACCOUNT_ID` and `WORKSPACE_ID` to the two IDs. Despite its name, the `ANTHROPIC_API_KEY` variable must hold an OAuth access token with the `org:admin` scope, because this endpoint does not accept Admin API keys.